Before a Zoom Windows Meeting SDK app is released, it should be tried on a clean machine that has no Visual Studio installation. By then its directory should hold the SDK DLLs from `\bin` plus the VC++ (Visual C++) runtime DLLs for its architecture, and `bin/aomhost` should have been treated as that architecture requires. Protected SDK files, those that cannot be re-signed, stay out of code signing. The upgrade process needs this command:

```cmd
cptinstall.exe -uninstall
```

Together these items form the deployment checklist in the Zoom plugin's deployment guide.